An administrator at a construction firm, Yusuf, finds that site managers have told Claude to stop asking before it posts to the project board. He wants the confirmation back without visiting each laptop.

The managers clicked **Allow for all tasks**, which saves an approval on the device for a tool of a plugin's remote MCP (Model Context Protocol) server in Claude Desktop on 3P. Administrator settings take precedence over these approvals, and Yusuf can act narrowly or broadly.

For the posting tool alone, he sets `"ask"` or `"blocked"` on it, in `orgPluginSettings` or a `managedMcpServers` entry, and Claude doesn't use the saved approval. For a broad change, he sets `mcpPersistentAlwaysAllowEnabled` to `false`. The prompt then stops offering **Allow for all tasks**, and Claude doesn't use saved approvals. Neither setting deletes them.